If two customers link their Claude organizations to your app through Linked billing (beta), each code exchange yields a token that can bill only the customer who approved. Customer A's token can't bill customer B, and it lasts up to 1 hour. Claude Platform returns this customer-owned credential in the `access_token` field. It is distinct from the token of your service account, and it needs secret storage.